**Q: Hi, new user here. I had Claude pinned in Outlook, hit Reply on a message, and now Claude isn't showing next to my draft. What do I do?**

Opening a draft is one of the actions that can stop Claude for Outlook even when the pane is pinned, and that covers replies, forwards, and new emails alike. If the Claude pane is not open beside your draft, select the Claude button from the draft, then pin the pane again using the pin icon at its top. If Claude was in the middle of a request when you opened the draft, it won't resume automatically, so check what it already did and send the request again.